**Effects of rule verdicts**

Rule review verdicts in the code-modernization plugin for Claude Code change what later steps do. A business rule marked wrong is not used as a test oracle. A high-priority rule under discussion stops the build commands until the discussion is settled. The plugin's live progress pane lists both kinds of rule under **Attention**, and later x-ray notes (the analysis context attached when Claude reads a legacy file) mention them.